**Stopping a developer from clearing their own change**

Priya maintains a billing service. She set her repository to need one approver and then watched a teammate's pull request pass with nobody else reading it. In Claude Approvals, whose policy file `.claude/approvals.yml` says who has to approve a pull request, that is expected: an author with write access can count toward a `seats` set that includes them, without approving, and can meet `seats: 1` alone (except on a fork's or an outside contributor's pull request).

To keep accounts out of a `seats` set, list them with `"!"`. For authors, the item is `"!pr/authors"`:

```yaml
# in .claude/approvals.yml, under rules
  - purpose: "Billing takes someone other than the author."
    paths: ["billing/**"]
    verdict:
      claude: comments
      seats: [{ count: 1, from: [humans, "!pr/authors"] }]
```

Priya merges the file into the default branch, because Approvals reads policy files from there.